Where does an admin permit API keys to call sensitive Claude Admin API endpoints like `DELETE /v1/organizations/users/{user_id}`? The control lives in the Claude Console rather than in the request: open platform.claude.com/settings/security and enable **Allow API keys to perform sensitive actions**. Until then, keys of every type are refused for these calls. A leaked key becomes able to make the same calls while the setting is enabled, and it's meant to be disabled again once nothing needs it.